**Decision guide: which KYC Screener skill fits the job**

The KYC Screener plugin for Claude includes a component named kyc-screener and three skills: kyc-doc-parse, kyc-rules and xlsx-author. This guide matches each skill to the situation that its marketplace description gives. KYC is know your customer, and AML is anti-money laundering.

| Situation | Skill | Result |
|---|---|---|
| An investor or client onboarding packet has not yet been parsed | kyc-doc-parse | Structured KYC fields |
| A parsed onboarding record exists | kyc-rules | A risk rating, rule outcomes and flags |
| A managed-agent session has no open Office app | xlsx-author | A .xlsx file on disk |

**When the packet is still raw,** choose kyc-doc-parse, which is meant to open a KYC screening. The fields that it produces cover identity, ownership, control, source of funds and document inventory.

**Once the record has been parsed,** kyc-rules is the skill to use, since it is meant to follow kyc-doc-parse. Working from the firm's KYC/AML rules grid, it gives the record a risk rating. Every rule outcome is listed with the rule cited, and anything missing or escalation-worthy is flagged.

**If a spreadsheet is needed and no Office app is open,** xlsx-author applies. Rather than driving a live Excel workbook, it works headless and writes the .xlsx file to disk, which is the approach described for managed-agent sessions in that state.